**The observability agent (Claude Cookbook)**

The observability agent is a Claude Cookbook example, published September 12, 2025, that pairs the Python Claude Agent SDK with the GitHub MCP (Model Context Protocol) server to assess a repository's CI health. It runs `claude-opus-5-5` against facebook/react with this prompt:

```python
prompt = """Analyze the CI health for facebook/react repository.
Examine the most recent runs of the 'CI' workflow and provide:
1. Current status and what triggered the run (push, PR, schedule, etc.)
2. If failing: identify the specific failing jobs/tests and assess severity
3. If passing: note any concerning patterns (long duration, flaky history)
4. Recommended actions with priority (critical/high/medium/low)
Provide a concise operational summary suitable for an on-call engineer.
Do not create issues or PRs - this is a read-only analysis."""
```